# Prompt caching for a repeated prefix on the Claude API

Many Claude API applications send the same system prompt and tool definitions on every call, and pay for them each time. Prompt caching is the cost lever for that pattern. It lowers spend without lowering output quality, so it is applied before any tradeoff such as lower effort or a cheaper model.

**Automatic first, explicit second.** Begin with automatic caching. An explicit breakpoint, a marker that you place at the end of the static prefix, is worth adding in two situations: when many independent conversations share that prefix, and when the layers of the prefix change at different rates.

**Gaps between calls.** Once the pauses between requests run longer than five minutes, switch to the 1-hour TTL (time to live) or send a keep-alive. The longer TTL has a limited reach. Calls that arrive hours apart fall outside it and gain nothing from the setting.

**What sits above the breakpoint.** Content above the breakpoint has to be static. Anything dynamic placed there, such as a value that differs per request, belongs in the user turn instead.

**Edits to history.** Every edit to the conversation context breaks the cache from the edited point onward. Client-side edits of earlier turns carry a second cost on models that run the preserved-thinking check: they also invalidate the thinking that came later in the conversation.

**When to leave it alone.** A cache that already reads well needs no change. Misses caused by concurrent batch requests are not cache breakers, so they are no reason to restructure the prompt.

To validate a caching change, measure with a warm cache. Run the sample sequentially and count from the second request on; otherwise the 1.25x cache writes dominate the result and a real saving looks like a regression.